**Claude put a table corner at (462, 653.5) on my 1075x1520 A4 scan. Where is that on the real page image?**

On a standard-resolution-tier Claude model, it is (537.5, 760.0). That tier resizes a 1075x1520 image to 924x1307, and Claude's coordinates refer to the resized version. Dividing gives 462 / 924 = 0.5 and 653.5 / 1307 = 0.5, the center of the page. Multiplying by 1075 and 1520 returns to the original scan. The Python below performs the whole mapping, and its default limits are the standard tier's.

```python
import math


def count_image_tokens(width: int, height: int) -> int:
    return math.ceil(width / 28) * math.ceil(height / 28)


def resized_size(width, height, max_edge=1568, max_tokens=1568):
    def fits(w: int, h: int) -> bool:
        return (
            math.ceil(w / 28) * 28 <= max_edge
            and math.ceil(h / 28) * 28 <= max_edge
            and count_image_tokens(w, h) <= max_tokens
        )

    if fits(width, height):
        return (width, height)
    if height > width:
        resized_h, resized_w = resized_size(height, width, max_edge, max_tokens)
        return (resized_w, resized_h)

    aspect_ratio = width / height
    lo, hi = 1, width
    while lo + 1 < hi:
        mid = (lo + hi) // 2
        if fits(mid, max(round(mid / aspect_ratio), 1)):
            lo = mid
        else:
            hi = mid
    return (lo, max(round(lo / aspect_ratio), 1))


def to_relative_coordinates(
    x, y, original_width, original_height, max_edge=1568, max_tokens=1568
):
    resized_w, resized_h = resized_size(
        original_width, original_height, max_edge, max_tokens
    )
    return (x / resized_w, y / resized_h)


rel_x, rel_y = to_relative_coordinates(462, 653.5, 1075, 1520)
print((rel_x * 1075, rel_y * 1520))  # (537.5, 760.0)
```